**Troubleshooting: missing headers after switching an OpenAI SDK client to the Claude API**

These entries apply to code that reads or sets HTTP headers itself while calling Claude through the OpenAI SDK compatibility layer, Anthropic's way of letting an official OpenAI SDK talk to the Claude API for testing and model comparison.

**Symptom: the request ID lookup on `request-id` finds nothing useful.**
The layer carries the Claude API request ID in `x-request-id`, in place of the `request-id` header. That header is fully supported, so point the lookup at `x-request-id`.

**Symptom: a dashboard shows remaining requests but no ceiling.**
The dashboard is probably reading `x-ratelimit-limit-requests`, which the layer does not send. The request limit appears in `x-ratelimit-requests`.

**Symptom: the token ceiling is blank as well.**
The cause is the same kind of rename. No `x-ratelimit-limit-tokens` header comes back, and the token limit is found under `x-ratelimit-tokens`.

**Symptom: a timing metric built on `openai-processing-ms` has stopped updating.**
The layer does not return `openai-processing-ms`. Remove the dependency on it or let the code tolerate its absence.

**Symptom: a check for `openai-version` fails on every response.**
This header is not returned either, so the check should be dropped for Claude API traffic.

**Question: does `authorization` need a different name?**
It does not. The `authorization` header is fully supported. What changes is the credential: replace the OpenAI key with a Developer API key from the Claude Console.